Claude Sonnet 5 performs close to Claude Opus 4.8 at a lower price, according to Anthropic's changelog announcement. Anthropic accompanied the claim with a chart that plotted agentic search pass rate by cost. On that chart, Claude Sonnet 5 matched Claude Opus 4.8 in some cases. The matching result is limited to those cases, while the general claim is that performance is close.